**Finding delivery errors for a telemetry destination in Rust**

The latest delivery error and success time of a beta telemetry destination are read from `delivery_health.traces`, where `last_error`, `last_error_at` and `last_success_at` sit; they are no longer directly under `delivery_health`. After a deletion, `BetaDeletedTelemetryDestination` reports `telemetry_destination_id` rather than `id`. The beta resource also matches the generally available API's fields and sends no beta value by default. This breaking change came on 2026-12-16 in version 0.2.0 of the Anthropic SDK for Rust, which also added telemetry destinations outside beta.